A graduate student cleaning survey data with Claude Code wants quicker answers for small edits and deeper thinking for the statistics. He can never remember what the levels are called, so he keeps them on a sticky note beside his monitor.

The command for this is `/effort`, which tunes speed versus intelligence in Claude Code. Version 2.1.111, released April 16, 2026, changed what happens when it is typed alone, with no arguments:

```
/effort
```

That call opened an interactive slider. The arrow keys moved between effort levels, and Enter confirmed the choice, so the student could browse the levels on screen without typing a name. The same release added the `xhigh` level for Claude Opus 4.7, between `high` and `max`; other models fell back to `high`.